**I've just connected MCPJam to Claude and I'm new to all this. What can I actually ask Claude to do with it?**

There are five kinds of work. Through the MCPJam connector, Claude can browse the MCP servers saved in your MCPJam projects and inspect the tools that each server has. It can also create and manage evaluation suites, and launch evaluation runs. When something fails, Claude can investigate the failure by going through the results and the traces. A session could follow that order: look at a saved server and its tools, build a suite to test it, start a run, and then dig into whatever failed. Keep in mind that evaluation runs consume your organization's MCPJam credits or its configured provider keys.